# Decision guide: which product fits your Agent Skill?

Agent Skills are directories of instructions and resources that Claude loads on demand. They are available across Claude's agent products: the Claude API, Claude Code, claude.ai and Claude Managed Agents. Support differs by product, so start from what you need.

**You want PowerPoint, Excel, Word or PDF work with nothing to configure.** Use claude.ai. Its pre-built Agent Skills are active when you create documents, and Claude uses them without any setup.

**You want those document Skills inside your own application.** Use the Claude API, which accepts pre-built and custom Skills alike. Either kind is named by `type` and `skill_id` in `container.skills`.

**You work in Claude Code.** Custom Skills are supported there, but the four pre-built document Skills are not offered. A PowerPoint task that depends on the pre-built Skill belongs on claude.ai or the API instead. Claude Code does ship with the open-source Claude API skill already bundled.

**You want to bring your own Skill to claude.ai.** Package it as a zip file and upload it. This is open to Pro, Max, Ultra, Team and Enterprise plans, provided code execution is enabled.

**You deploy through a cloud platform.** On the cloud platforms that offer Skills, the Claude API details carry over. The exceptions concern sharing scope, meaning how custom Skills are shared, and each platform's own availability, so check both for your platform.